**What exactly triggers `invalid_storage_arn`? We're on Claude Platform on AWS.**

Two kinds of External Storage ID cause it. External Storage is the beta feature for registering a bucket from your organization's own cloud account, and on Claude Platform on AWS the API checks the ID that a request uses for it. You get `invalid_storage_arn`, an HTTP 400, when that ID is neither a bucket ARN nor an `estrg_` ID. You also get it when the ID is an `estrg_` ID that belongs to AWS storage. The second case catches IDs that look well formed: AWS storage has to be named by its bucket ARN, in the form `arn:<partition>:s3:::<bucket_name>`.